The Daily report, as defined in the StockPilot weekly-report skill in Anthropic's anthropics/cwc-workshops repository, is a low-stock list showing the action taken for each SKU, with one summary notification at the end. It is a variation on the skill's weekly format: it leaves out the Open POs (open purchase orders) and Forecast Risk sections, and it leads with the actions taken.